Data that an Artifact saves while people use it, and files uploaded separately from a version, can live outside the version's files. A Compliance API download may therefore miss them: a single file never includes such content, and a ZIP of a version's files has it only when the `files.json` index lists it. For Artifacts other than Claude Docs and Claude Sheets, `GET /v1/compliance/apps/code/artifacts/{artifact_id}/content` fetches the latest version, delivering it as a ZIP when it has several files and `multi_file_format=zip` is set.